The tool spec template in Anthropic's single-agent-loop-kit, `skill/templates/tool_spec.md`, sets the unit of a tool with this rule: "One tool per thing the user wants done, not one per API." A tool therefore maps to a user's goal rather than to a single backend endpoint. Since one tool can call several APIs, the template includes a field for naming them in the sequence they are called:

```markdown
**APIs it wraps** (in call order):
```